A payments clerk at a marketplace needs to show her supervisor every transaction of at least 100 units of one token, with no upper limit.

In a TRES Finance ledger URL this is the `amountBetween` range filter, described by the tres-ledger-link skill in the TRES Finance plugin for Claude Code. Its format is `<min>,<max>`. Either side may be empty, but the single comma is always required:

```
amountBetween=100,500
amountBetween=100,
amountBetween=,500
```

The first line is a range from 100 to 500, the second means at least 100, and the third means at most 500. The clerk needs the second, trailing comma included. The filter is paired with `amountAsset`, which takes a single asset ID, and if that ID is unknown the skill has Claude look it up rather than guess.